A newsletter-layout tool needs a compare view that shows two revisions of a formatting package side by side. The developer counts four read calls and starts drafting four permissions, one each for the package, its history, a revision and that revision's contents.

One is enough. On Claude Platform on AWS, the IAM action `GetSkill` in the `aws-external-anthropic` namespace authorizes all four skill read routes:

```text
GET /v1/skills/{id}
GET /v1/skills/{id}/versions
GET /v1/skills/{id}/versions/{version}
GET /v1/skills/{id}/versions/{version}/content
```

Even the route that lists versions falls under `GetSkill`, so the compare view's role needs that single grant. It also means anyone holding `GetSkill` can read version content. Making a new skill is a different permission: `POST /v1/skills` needs `CreateSkill`, which the compare view can go without.